A teenager training for her national team finishes a problem in two minutes and feels uneasy, since contest questions are rarely that easy. She may have misread it. Step 1 of the math-olympiad skill's workflow, in Anthropic's anthropics/claude-plugins-official repository, is an interpretation check done before any solving. Claude lists 2-3 ways the problem could be read and asks whether each reading is trivial. If one reading makes the problem easy and another makes it hard, the hard one is almost certainly intended. Claude then states which interpretation it is solving and why. The skill cites the Aletheia case study, which found that 50 of 63 "technically correct" solutions were for the wrong interpretation, and it notes that olympiad problems often have a trap easy reading.